**Q: How do I get permission to add and remove people in a Zoom shared space, and to make someone an administrator or take that role away?**

You use granular OAuth scopes, which Zoom ties to individual API endpoints. The Zoom plugin in Anthropic's knowledge-work-plugins repository has a reference of them, and for Team Chat shared space membership it lists:

- Add members: `team_chat:write:shared_space_members`
- Remove members: `team_chat:delete:shared_space_members`
- List members: `team_chat:read:list_shared_space_members`
- Promote members to administrators: `team_chat:write:shared_space_administrators`
- Demote administrators to members: `team_chat:delete:shared_space_administrators`

All five also come in an `:admin` variant, for example `team_chat:write:shared_space_members:admin`. Promotion uses the `write` action and demotion uses `delete`, both on `shared_space_administrators`.